**Checking on a held-back version without disturbing it**

*An admin's save is sitting unserved until its content scan finishes. Where do I see its result in the Claude Enterprise Plugins API, and what could knock it out of the queue?*

That is a waiting version: it is stored, but the served version has not changed. Read it directly, because the plugin object reports only the served version's scan:

```
GET /v1/organizations/plugins/{plugin_id}/versions/{version}
```

Use the same call for the scan of a fresh upload.

Two API actions cancel the wait. One is a successful request to set the served version. The other is an upload that becomes the served version, after which the formerly waiting version is served only if someone chooses it.